**The billing-customers limit: every model request needs a `passthrough` payer**

The *limited to billing customers* restriction belongs to Linked billing, the beta Claude Platform OAuth feature that charges Claude API usage to a customer's own Claude organization. Anthropic applies it to some organizations that pass Claude API access on to their customers. Under it, each model request must bill a linked user profile (the record in your organization that stands for a customer), and that profile's `access_type` must be `passthrough`. Billing an `application` profile, or billing no profile, gets `linked_billing_required`.